**The `Placed` hook runs for every mod's rows**

A `ui.render` hook registered with `{ component: 'Placed' }` draws transcript rows that Claude Code mods add with `$.ui.place` (v2.1.314 or later). It fires for rows from all mods, and a different mod may pick the same `id`. The JavaScript hook therefore compares `e.props.plugin` with `$.plugin.name` and checks `e.props.id`, calling `next(e)` for any row that isn't its own.

```javascript
on('ui.render', { component: 'Placed' }, async ($, e, next) => {
  if (e.props.plugin !== $.plugin.name || e.props.id !== 'build-status') return next(e)
  const { Text } = $.ui.resolve(e)
  return Text({ children: ['Build: passing'] })
})
```